**Q: I heard Anthropic has a framework for keeping Claude Code costs under control on Google Cloud. What is it?**

Anthropic described it in the article "Manage costs and demonstrate ROI for Claude Code on Google Cloud", published on October 27, 2026 and inspired by a webinar with Google Cloud. The framework has three independent levers for governing spend. Control means creating guardrails that guide usage without over-restricting access or unintentionally blocking people. Track means granular oversight of where spend is happening, and where it will continue to go, before the bill arrives. Prove means identifying the value the organization gets from spending tokens and attributing exactly where that value comes from. The article presents them in the order control, track, prove.